The Compliance API's Get chat messages endpoint shows only part of a subagent's work when a Claude Enterprise chat continues in a session in the cloud. A subagent is an agent to which Claude delegates work. The chat includes the delegation, its result, and the files and artifacts the subagent creates or sends. Other tool calls by the subagent, connector and web calls among them, are in the remote session transcript without being marked as a subagent's. Calls inside a skill or another subagent that the subagent runs are not always returned.